**`CLAUDE_CODE_DISABLE_OFFICIAL_MARKETPLACE_AUTOINSTALL`**

This environment variable, delivered through the managed `env` block, stops interactive Claude Code terminal sessions from auto-registering the official plugin marketplace:

```
CLAUDE_CODE_DISABLE_OFFICIAL_MARKETPLACE_AUTOINSTALL=1
```

A marketplace that is already registered isn't removed. Unsetting the variable later doesn't undo it: a machine that started once with it set doesn't resume auto-registration. The `strictKnownMarketplaces` allowlist and `blockedMarketplaces` blocklist gate the same auto-registration without the variable.